Priya edits a newsroom's Slack guidance for Claude and notices that the text applying in one channel is longer than what she wrote there. She wants to trace which layers added to it and in what order.

In the beta Claude Tag API, instructions add up: the text of every settings level that sets them is joined, broadest first. For that reason `sources.instructions` on a Slack channel object is an array, unlike the single source given for a setting such as `model`. It lists every settings level that contributes text to `instructions`, broadest first, in the order the text is joined. When only the channel contributes, the shape is:

```json
"instructions": [
  {"slack_channel_id": "slack_channel_id", "type": "slack_channel"}
]
```

The array is empty when no level contributes. Priya's tool should loop over the entries and handle an empty list, not read `type` directly from `sources.instructions`.